No server at the translation agency reaches the internet directly; an intermediary relays every outside request and drops any session that passes 30 minutes or a set number of megabytes. A developer wiring Claude to the agency's glossary tools needs to tell the network team which traffic will cross that intermediary and what to change.

The Claude Enterprise MCP tunnel stack can run through such a forward proxy, and only the stack's connections to Anthropic use it. Her request has two parts, whatever forward proxy is involved. First, allow those connections: `tunnel-client` to `elm.relay.anthropic.com` and `maple.relay.anthropic.com`, and `setup` to `api.anthropic.com`, on 443 TCP. Second, set no time or size limit on the tunnel client's connections. They are long-lived, and closing one ends the calls on it, so the 30-minute cutoff would stop glossary lookups in progress.